**Q: I run a bakery and I'm new to all this. I assumed Claude just read a huge pile of text and that was the whole training. Is there more to it?**

There is a second step. Large language models like Claude are trained in two stages.

The first stage is pre-training. Here the model learns patterns from billions of examples, which is roughly the "huge pile" you had in mind.

The second stage is fine-tuning. In this stage the model learns to follow instructions helpfully.

So when you ask Claude to explain your bakery's ordering process to a new employee, both stages are relevant. Pre-training is where the model learned patterns, and fine-tuning is where it learned to respond to a request like yours in a helpful way.